Two lines are added, two are subtracted and two can go either way on the path from a beginning balance per the prior-period close (X) to an ending balance per the general ledger at period end (Y). Additions or new activity (A) and accruals booked this period (B) are added. Reversals of prior accruals (C) and payments or settlements (D) are subtracted. Reclasses or adjustments (E) and foreign exchange (FX) translation (F) are added or subtracted. This layout is the schedule prescribed by the roll-forward skill in Anthropic's anthropics/financial-services repository on GitHub.